**Q: For higher earners, the safe harbor check in tax-season-organizer uses 110% of last year's tax instead of 100%, yes?**

Yes. The safe harbor check is the sixth and final step of the quarterly estimated-tax calculation in the tax-season-organizer skill, part of Anthropic's Small Business plugin. In it, Claude notes whether the user should verify their estimated payments against the prior year's tax. The benchmark is 100% of prior-year tax, and it rises to 110% when adjusted gross income (AGI) is over USD 150k. Like the rest of the skill's output, the note concerns US federal tax and is prep material for an accountant.